The developer of a dog-grooming appointment assistant copied a long address out of Idira's response and is about to paste it whole into Claude Platform as the party that issues the app's tokens. It ends in `/.well-known/openid-configuration`.

That ending has to come off. In Workload Identity Federation, the federation issuer for an Idira Secure Workload Access (SWA) trust domain is registered with the issuer URL, not the discovery URL. The issuer URL is the trust domain's `jwt.discovery_endpoints.oidc_discovery_url` value with the trailing `/.well-known/openid-configuration` removed.

For tenant subdomain `acme` and trust domain `prod.example.com`, the issuer is registered in `discovery` mode like this:

```json
{
  "name": "swa-prod",
  "issuer_url": "https://acme.secretsmgr.cyberark.cloud/api/swa/trust-domains/prod.example.com",
  "jwks": { "type": "discovery" }
}
```

These values apply in both the Claude Console wizard and the Admin API. The developer substitutes the company's own subdomain and trust domain name.